**`:mock_sleep` and `:time_now` in the Anthropic Ruby SDK's tests**

`:mock_sleep` and `:time_now` are thread variables that `Kernel#sleep` and `Time.now` honour in the test suite of the Anthropic Ruby SDK. Thanks to them, retry paths don't really sleep during tests. The repository's CLAUDE.md tells contributors to set `:mock_sleep` in `setup` whenever a test can retry:

```ruby
Thread.current.thread_variable_set(:mock_sleep, [])
```